Before an ad-campaign agent on `claude-opus-5-6` raises a daily spend limit in a web dashboard, a marketer approves it in a pop-up. The developer wants quicker actions but fears that starting calls mid-reply would skip the pop-up, and has begun copying the approval logic into the driver, the code that operates the browser.

The copy isn't needed. In the SDK browser and computer toolsets (beta, Python and TypeScript), `run_tools_eagerly=True` (TypeScript: `runToolsEagerly: true`) moves the moment a call can start and leaves the checks in place. The SDK still calls the URL policy, the file policy and `confirm`, the approval callback, before a call runs.

What changes is timing. With early start, `confirm` can be called while Claude's response is still streaming, so the pop-up may appear before the reply is complete. A call that has started can't be undone.